Connected to her employer's VPN, Yuki speaks a prompt to Claude Code and sees `Voice stream error: WebSocket upgrade rejected with HTTP <status>`, with a number in the 400s as the status. She assumes the internet is down, yet websites load.

In Claude Code voice dictation, this message means a server refused the connection with that HTTP status, so it isn't a network outage. A 400-range status usually comes from a stale sign-in, or from a proxy or bot-protection service answering in place of the transcription service. Yuki runs `/login` to refresh her sign-in. If the status persists, she checks for a VPN or proxy on her network path.

Retries depend on the status. When the rejection arrives during recording, Claude Code retries a status outside the 400 range once before showing the message. A 400-range status isn't retried.